**Q: I remember roughly what the witness said at an earlier session, but nobody can find the exact wording. What is the litigation-legal deposition-prep skill supposed to put in the outline?**

The deposition-prep skill in Anthropic's litigation-legal plugin tells Claude never to fill the gap. When the exact words from the record can't be found, Claude is to paraphrase without quotation marks, attribute the statement clearly, and attach a verification tag, as in the skill's example:

```
Witness previously testified that X [verify against record — Tr. p. __].
```

It also marks the placeholder for the missing quote:

```
[verify exact quote — record cite pending]
```

Every `[verify exact quote]` marker must then be flagged in the reviewer note.